# Decision guide: square brackets or `argument-hint` in a Claude Code skill

A Claude Code skill is defined by a `SKILL.md` file whose frontmatter carries metadata fields, including `description` and `when_to_use`. Authors often want to mention an argument with a placeholder like `<branch>`. Those two fields do not display angle brackets literally: Claude Code renders `<` and `>` in them as `&lt;` and `&gt;`, which turns the placeholder into `&lt;branch&gt;`. Two techniques avoid that result.

| | Square brackets | `argument-hint` |
|---|---|---|
| Change to make | Replace `<branch>` with `[branch]` | Move the placeholder to a new `argument-hint: <branch>` line |
| Where it shows | In the field, as typed | After the command name |
| Angle brackets kept | No | Yes |

**Choose square brackets** when the placeholder belongs in the sentence that describes the skill:

```yaml
---
description: Summarize the commits on [branch]
---
```

**Choose `argument-hint`** when the placeholder should appear next to the command:

```yaml
---
description: Summarize the commits on a branch
argument-hint: <branch>
---
```

**Ask one more question before choosing `argument-hint`.** Will the same skill also be uploaded to claude.ai or the Skills API? If so, find out first whether that destination accepts the `argument-hint` field. Claude Code skills follow the Agent Skills open standard, but Claude Code extends the standard with features of its own. Square brackets change only the text of an existing field and add no new one.